**Network access that bypasses the egress allowlist**

Some processes in Claude Desktop on third-party (3P) can reach hosts you never listed. Command hooks and plugin-supplied language servers, when outside Claude's virtual machine, are launched by Claude Code outside its sandbox, so no list entry constrains them. Inside the virtual machine's sandbox there is another exception: when a plugin adds a command-line tool there, that tool may connect to the hosts declared by the plugin, regardless of your entries. These are limits on the coverage of the egress allowlist key, `allowedEgressHosts`.